**I expected the analytics usage endpoint to hand me a plain JSON array of rows, and my parser broke. What does it actually return?**

It returns an object. A 200 response from the Claude API's beta Get Token Usage By Dimension endpoint (`GET /v1/organizations/analytics/usage`) has four top-level fields:

- `data` is the array of usage rows.
- `data_refreshed_at` is the timestamp of the export that served the response. It is null, with empty `data`, when no export covers any of the range yet.
- `has_more` says whether another page exists.
- `next_page` is the opaque pagination cursor, null when `has_more` is false.

Pass `next_page` as the `page` parameter and leave the other parameters unchanged. A cursor can expire after a data refresh, giving HTTP 410, and you then restart from the first page.